The "Features of Claude" section in the Claude Academy course Claude with Amazon Bedrock is made up of six lessons: Extended thinking, Image support, PDF support, Citations, Prompt caching and Rules of prompt caching. It sits between the Retrieval Augmented Generation section and the Model Context Protocol section, and the quiz on features of Claude follows its final lesson.